**I'm sketching a config schema for our Claude Managed Agents wrapper. Should my session object have a `model` field?**

Leave it off. Claude Managed Agents (beta) splits things between two objects: the agent, which is the persistent configuration, and the session, which you create for each run. Three settings live on the agent and never on the session: `model`, `system` and `tools`. In your schema, put the model choice, the system prompt and the tool list in the agent definition. The code that starts a run creates a session and refers to the agent by its ID. The `claude-api` skill in Claude Code covers this split when you run `/claude-api managed-agents-onboard`, and it templates an agent config for you.